Leila finished setting up an agent for her recipe-publishing business and now has a folder of generated files. She needs to add a software package and also change when runs start, but she can't tell which file holds what.

The launch-your-agent skill maps the Claude Managed Agents architecture of brain, hands and session one-to-one onto the files of its build kit, the founder's editable copy of the configuration.

The brain, the model plus harness, becomes `agent.json` and appears on the overview page as the Agent, Tools and Skills cards. The hands, the sandboxed execution environment with its packages and networking, become `environment.json` and the Environment card. The session corresponds to each run, whether started by the founder, a cron or their app, and becomes `LAUNCH.md` / `deployment.json` and the Deployment card.

Leila's package therefore belongs in `environment.json`, and her timing change concerns `LAUNCH.md` / `deployment.json`.